**Checking or correcting what Claude remembers in Slack**

When something Claude has remembered in Slack needs to be read, fixed or removed, an Owner can do it: Owners are able to view, edit and delete the stored context. That context is kept at two scopes, the individual channel and the Slack workspace. It is the memory of Claude Tag, the beta feature on Team and Enterprise plans that lets people hand work to Claude by tagging @Claude in a conversation.